**Q: I belong to more than one organization on ThunderPhone. If I connect it to Claude, how does login work, and can Claude reach all of them?**

According to ThunderPhone's listing in the Claude marketplace, access is confined to the organization you approve: every tool in the ThunderPhone connector is limited to that organization. The listing describes sign-in as OAuth 2.1 with scoped access. Its exact wording is "sign-in is OAuth 2.1 with scoped access, and every tool is limited to the organization you approve." By that account, the limit covers the whole tool set, whether Claude is creating a phone agent, reading a call transcript or checking billing in your ThunderPhone workspace.